**Why recent user activity may be missing or may change**

A request for very recent per-user activity can fail, and numbers fetched once can differ by a few percent when fetched again some days later. Both behaviors are expected in Claude Enterprise analytics on the Claude API. Data usually arrives about 1 day behind, though the delay depends on the query, and it can be revised afterward. The error for a too-recent date states the latest day that can be requested. This applies to the List User Activity endpoint, `GET /v1/organizations/analytics/users`.